**Claude cut everything evenly. Is that what it recommends?**

*I asked Claude to chart losing our grant, and it reduced programs, ops and fundraising by the same proportion. We'd never do that. Is Claude advising an across-the-board cut?*

No. In a budget-loss scenario drawn in a Claude app chat, the proportional cut Claude shows first is a starting point, not advice. You're the one who knows which categories have slack and which are mostly fixed costs. Check the one-sentence read for that scenario against your own sense of where the pain would land. If it doesn't match, tell Claude what you're seeing, and the next version will come closer to what you'd actually present.